**Q: I'm new to this. Where do I actually get Zoom's Meeting SDK for Linux, and what file am I looking for?**

You download it from the Zoom Marketplace at marketplace.zoom.us. According to the Linux guide in the Zoom plugin for Claude, a partner-built plugin in the anthropics/knowledge-work-plugins repository, the Zoom Meeting SDK for Linux comes as a tar archive named in this pattern:

```
zoom-meeting-sdk-linux_x86_64-{version}.tar
```

The `{version}` part is a placeholder for the SDK version number. Once the archive is downloaded, extract it. Downloading and extracting is the first step of the guide's quick start, and the next step copies the SDK's headers and libraries into your project.